Fifteen to twenty minutes is the window in which onboarding for Anthropic's Small Business plugin should still finish, even when Claude reads the owner's website along the way. Reading the site is meant to remove questions from the interview wherever the site already supplies the answer, rather than to add a separate round of research. This goal opens the website-research reference of the plugin's smb-onboard skill, found in the anthropics/knowledge-work-plugins repository on GitHub.